**Q: I'm poking around the Zoom plugin in Anthropic's knowledge-work-plugins repo. Is there a list of Zoom's Commerce endpoints in there, or was it written by hand from memory?**

There is a list, and its methods and paths are generated rather than written by hand. The partner-built Zoom plugin in the GitHub repository anthropics/knowledge-work-plugins includes `skills/rest-api/references/commerce.md`, which describes itself as the authoritative endpoint inventory for Commerce. The file mirrors the official Zoom API Hub OpenAPI document for that product area, published at https://developers.zoom.us/api-hub/commerce/methods/endpoints.json. Its endpoint methods and paths are generated from the `paths` object of that Zoom API Hub document. The file groups the endpoints by tag and gives each one's method, path, summary and operation ID.